**Q: Our credential covers several workspaces. Does the Anthropic Java SDK have anything for specifying the workspace on a request, or for seeing the workspace on a response?**

It has something for each direction, added in different releases. On the request side, version 2.61.0 (2026-09-04) added the `workspace_id` request option for multi-workspace credentials, which is your situation. On the response side, version 2.55.0 (2026-08-18) had already added client helpers for accessing the workspace ID in response headers.

A Java project on 2.55.0 through 2.60.0 has the response header helpers but lacks the request option. Version 2.61.0 was the first to have both.